**How to Run a Multi-Reference Edit with nano-banana-2 in QuickDesign**

These steps follow the QuickDesign skill for Claude, from the anthropics/claude-plugins-community repository. They produce a still image in which an avatar (the person shown in the ad) holds the user's real product.

1. **Take stock of the uploads before writing any prompt.** If the user sent 3 product angles, all 3 go into the command. A single-image edit made when several product photos were available is the regression the skill warns about.

2. **Trim the set if it is large.** The skill describes up to about 5 references as well supported for nano-banana-2 edits. Past that number, nano-banana-2 starts dropping subtle ones, so the most informative angles should be chosen.

3. **Order the flags deliberately.** Labels are assigned by position: the first `--reference-image` is `@Image1`, the next is `@Image2`, then `@Image3`. In the pattern below, the avatar supplies identity, the side photo is the product hero, and the top photo supplies detail.

```bash
quickdesign image generate \
  --model nano-banana-2 \
  --reference-image /path/to/avatar.jpg \
  --reference-image /path/to/product-side.jpg \
  --reference-image /path/to/product-top.jpg \
  --aspect-ratio 9:16 \
  --resolution 2K \
  --prompt "@Image1 holds a sneaker matching @Image2 exactly (replicate the stitching pattern visible in @Image3)..." \
  -o ./edit.png --wait
```

4. **Refer to photos by label.** The prompt names `@Image1`, `@Image2` and `@Image3` instead of describing what they show.

5. **Watch the opening verb.** A prompt that begins "Compose a vertical 9:16 frame..." causes nano-banana-2 to regenerate a fresh, AI-looking image instead of editing the avatar, the skill says, and multiple references do not prevent this. For UGC (user-generated-content style) ads, it recommends edit-style wording such as `Edit @Image1: add ...`.